**Migration checklist: from the legacy Admin API reports to Usage and Cost Analytics**

A Claude Console job that reads `GET /v1/organizations/usage_report/messages` and `GET /v1/organizations/cost_report` needs these changes before it moves to Claude Platform's Usage and Cost Analytics API (beta), at `/v1/organizations/analytics/usage` and `/v1/organizations/analytics/cost`.

- **Reinterpret `limit`.** The legacy reports count time buckets with it, and the new endpoints count rows. The legacy values are below. Legacy calls that remain should keep following `next_page` while `has_more` is true, and repeat their polling only about once a minute, although paging itself can be faster.

| Legacy bucket width | Default `limit` | Maximum |
| --- | --- | --- |
| `1d` | 7 | 31 |
| `1h` | 24 | 168 |
| `1m` | 60 | 1,440 |

- **Validate the dates.** The new endpoints require `starting_at`, on or after 2026-01-01 and inside the past 456 days. Cut long periods into requests of 31 days or less, or 24 hours or less with `1m` buckets.
- **Replace `description` grouping.** The legacy cost report's `description` grouping no longer exists. The new `/cost` endpoint splits by `cost_type` and `token_type`, on top of as many as five `group_by[]` dimensions.
- **Expect nulls.** Any dimension missing from `group_by[]` is `null` in each row.
- **Reuse filters.** One set of filters serves both `/usage` and `/cost`.
- **Add a restart path.** A data refresh can expire the paging cursor mid-read. The API then answers HTTP 410, to curl and SDK iterators alike, and the read has to begin again at page one.
- **Account for Priority Tier.** Committed requests carry `service_tier: "priority"` on `/usage` and add no token cost on `/cost`. Neither endpoint includes the commitment fee.